A developer who skips the client SDKs and writes raw HTTP calls to Claude must state two things on every request to the Claude API: which API version the request uses, and that the content is JSON. The version, for example `2026-10-21`, goes in one header, and `application/json` goes in the other. The two required headers are `anthropic-version` and `content-type`:

```http
content-type: application/json
anthropic-version: 2026-10-21
```